Aisha has just spent an hour in a chat with Claude reworking the figure legends for her manuscript, and she is happy with how they turned out. Another paper is coming next month, and she dreads repeating the whole process.

A skill solves this. It is a set of written instructions that Claude opens when a job matches it, and Aisha can arrive at one by either of two routes. The first is to give Claude instructions upfront, spelling out what she wants. The second is to do the work herself first and afterward ask Claude to create a skill that outlines the workflow she just went through. Since the work is already done, the second route suits her: she asks Claude to capture those steps as a skill, so that she doesn't have to do it all again next time.